Employment Legal is a plugin listed in the Claude marketplace on claude.com. Its listing describes five kinds of work. The plugin reviews hires and terminations for jurisdiction-specific risk flags, and it classifies workers against the controlling state test. It also tracks leave deadlines before they are missed, runs internal investigations, and drafts policies with state supplements where the law differs.